**A few minutes' pause, then another try**

Sometimes, while you connect a bucket in your own cloud account to Enterprise Frontier Safeguards (EFS), which is in beta, the Claude Console tells you that Anthropic couldn't run its test. Try once more after a few minutes. Your Anthropic account team should hear about it if the message keeps showing. The check that produces this message is **Test setup**.